Kwame, a secondary school music teacher, is laying out slides for a spring concert. He likes the warm palette he picked, but he still has to settle what goes behind the words and what color the words should be. His palette is Sunset Boulevard, a theme in the theme-factory skill of Anthropic's anthropics/skills repository on GitHub, and two of its four colors cover exactly these jobs. Warm Sand, `#e9c46a`, is meant for highlighting and backgrounds. Deep Purple, `#264653`, is meant for dark contrast and text. Following those roles, Kwame fills the panel behind the list of performers with `#e9c46a` and sets the names in `#264653`. He also uses Warm Sand to highlight the concert's start time, since highlighting is the other purpose the theme gives that color.